**Port 4010 and the mock server in Anthropic Python SDK tests**

Port 4010 is where a Steady mock server listens during a test run of the Anthropic Python SDK. The server is started automatically as long as `TEST_API_BASE_URL` has no value set, and setting `TEST_API_BASE_URL` skips that startup. In the anthropic-sdk-python repository, the script that launches the mock server and runs the whole suite is `./scripts/test`.